Lowercase names joined by underscores, such as `content_sha` and `headline_metric`, are the convention throughout the state file behind a hillclimb eval report on Claude Platform. The file is written as JSON, and the sequence of items in each array is kept as given. At the top level, one entry identifies which schema the `state.json` contents follow, and for version 2 it reads:

```json
"schema": "hillclimb/v2"
```